`granular-scopes.md` is a reference file in the OAuth skill of the partner-built Zoom plugin for Claude, kept in Anthropic's knowledge-work-plugins GitHub repository. It maps Zoom API endpoints to granular OAuth scopes, the permission strings that go with each endpoint. For the Zoom Events groups Files, Hubs, Registrants, Reports, Sessions, Speakers and Ticket Types, every endpoint has two scopes. One is a base scope shaped as `zoom_events:<action>:<resource>`, and the other is that same string ending in `:admin`. Getting session information is one example:

```
zoom_events:read:session
zoom_events:read:session:admin
```